A developer who wants to suggest a change to the documentation of Anthropic's C# client library does so by opening an issue. That instruction comes from CONTRIBUTING.md, the contributor guide in the GitHub repository anthropics/anthropic-sdk-csharp. The same guide says where the documentation is found: the pages for the Anthropic SDK for C# are at platform.claude.com/docs/en/api/sdks/csharp.